**The two values of `thinking` in `models.settings`**

`thinking` takes `enabled` or `adaptive` and selects the thinking mode that a self-hosted Claude Managed Agents server requests for a model. It is a field of that model's entry in `models.settings`, the file-only setting that changes or extends the built-in model catalog. Its companion, `thinking_budget`, is the number of tokens that the server sends as the thinking budget with `thinking: enabled`.